The environment variable `ANTHROPIC_API_KEY` connects a Developer API key to Anthropic's tooling for the Claude API. A Developer API key is the secret, created in the Claude Console, that lets code call Claude. Once the variable holds that secret, both the Claude SDK and the CLI read it automatically. In bash, one line assigns it for the current shell session:

```bash
export ANTHROPIC_API_KEY="sk-ant-..."
```

Replace `sk-ant-...` with the full key value that you copied from the Console.